**Prompt caching threshold by model**

Prompt caching requires a prompt to reach a minimum length, and Claude Sonnet 5.6 lowers that minimum compared with several earlier models:

| Model | Minimum cacheable prompt |
| --- | --- |
| Claude Sonnet 5.6 | 512 tokens |
| Claude Sonnet 5, 4.6, 4.5 and 4 | 1,024 tokens |
| Claude Haiku 4.5 | 4,096 tokens |

After a migration from any of these, prompts that were too short to cache can qualify once they reach 512 tokens.